**Targeting a workspace during federation token exchange in C#**

Choosing a specific workspace when exchanging an OIDC (OpenID Connect) federation token became possible in the Anthropic C# SDK on 2026-05-05, with version 12.19.0. The preceding release, also dated 2026-05-05, is where auth profiles, interactive OAuth and Workload Identity Federation first appeared in the C# client, along with the ability to set headers via env (the environment). That preceding release was version 12.18.0.